# Where the Claude for Outlook model menu gets its entries

The model menu sits at the bottom of the chat pane in Claude for Outlook. For organizations that deploy the add-in through a third-party platform, the origin of its entries depends on the connection path, and the origin determines how an IT team changes them.

**A list from the gateway.** On an LLM gateway that uses `gateway_api_format: anthropic`, the add-in asks the gateway with `GET /v1/models`. The menu needs a successful answer for the user's token within 5 seconds. The model ID has to be in that answer. Outlook doesn't add an ID to the menu when its only appearance is in the `available_models` key of the manifest or bootstrap response.

**A check made at connection.** On Foundry direct, where the add-in calls a Microsoft Foundry resource itself, it looks at which models are deployed only when it connects. A deployment created afterward reaches a user's menu through a log-out and a new sign-in. That log-out deletes the user's saved Outlook conversations, writing style, and what Claude has learned about their writing. For this reason users should try sending a message first, choosing another model if the menu is present, and skip the new sign-in when the message works and they have no need for the menu.

**A built-in list.** Bedrock direct, Vertex AI direct, and gateways set to `gateway_api_format: bedrock` or `vertex` use a model list built into the add-in, so Outlook shows the menu on these paths. A listed model can still fail. When the selected one does, the user chooses another from the menu.